SSH sessions in the Code part of Claude Desktop changed their launch behavior in v6.28899.2 (2026-11-19). The change concerns sessions saved in one of three modes: Auto, Accept edits or Bypass permissions. If such a session moved to Plan or Manual while the app was closed, it stays in Plan or Manual when the app launches and doesn't return to the saved mode.